**Asking for an interface in plain words**

A developer who wants a dashboard, a landing page or a settings panel can describe it to Claude in natural language. Requests of this kind look like the following:

```
"Design a settings panel with dark mode"
"Create a dashboard for a music streaming app"
"Build a landing page for an AI security startup"
```

These three prompts are the usage examples in the README of the Frontend Design plugin (`frontend-design`), which Anthropic keeps in the `/plugins` folder of its `claude-plugins-official` repository on GitHub.